**Can our SIEM alert us when the Inference hooks breaker trips, or does somebody have to watch claude.ai?**

Your SIEM can do it. The circuit breaker in Inference hooks (Claude Enterprise) halts calls to your AI security server after sustained failures, and each trip is written to your organization's Activity Feed as an `inference_hooks_circuit_breaker_tripped` activity. Any monitoring that ingests the feed can alert on that name.

Expect a single activity per trip. The feed does not add one for each affected request, so the event count tells you how many trips occurred. Recording depends on the Compliance API being enabled for your organization, so check that first. Administrators also receive a notice in the claude.ai notification center when the breaker trips.